Three situations make risk detection, Claude's daily review of agent sessions in self-hosted Claude Managed Agents, a good fit:

1. Agents work with code, credentials, or internal systems, and you want misuse of that access shown without anyone reading every session history.
2. You want to know how to fix a risk, and each finding includes a recommended fix.
3. You want to stop an agent that keeps taking risky actions, which automatic pause can do.